**`PermissionResultAllow` and `updated_input` (Python Agent SDK)**

`PermissionResultAllow` is what a `can_use_tool` permission handler returns in the Python Agent SDK to let a tool call proceed. Its `updated_input` argument carries the input that the tool will use. Passing `input_data` back as it arrived allows the call unchanged. Passing a modified copy rewrites the call, for instance to point a `Write` or `Edit` at a sandbox path.

```python
# Rewrite the path
safe_path = f"./sandbox/{input_data['file_path']}"
return PermissionResultAllow(updated_input={**input_data, "file_path": safe_path})

# Or allow unchanged
return PermissionResultAllow(updated_input=input_data)
```